On Claude Code v2.1.275, an LLM gateway or upstream that validates tool types may refuse every request with a `400` about an unrecognized type, for example `Input tag 'advisor_20260301'`. A gradual rollout added an advisor tool declaration, holding no conversation content, to requests even when the advisor was off. It passes without trouble through a gateway that forwards body fields unchanged. From v2.1.276 onward, Claude Code sends it behind an `ANTHROPIC_BASE_URL` gateway only if the advisor is turned on, so updating solves the problem. Anyone remaining on v2.1.275 can drop the declaration with `CLAUDE_CODE_DISABLE_ADVISOR_TOOL=1`.